The scientific-problem-selection skill, included in Anthropic's bio-research plugin, points to both a paper and a university course as its background. Its foundational reference is Fischbach and Walsh's 2024 Cell paper "Problem choice and decision trees in science and engineering." Next to that citation, the skill adds the note "Based on course BIOE 395 taught at Stanford University."